# How to finish onboarding an end customer to Enterprise Frontier Safeguards on Amazon Bedrock

Enterprise Frontier Safeguards (EFS) keeps retained prompts and responses in customer-controlled storage. A platform, meaning a company that serves Claude to its own end customers through Amazon Bedrock, gives each EFS end customer a dedicated Bedrock project and links it to a user profile, which identifies that customer to Anthropic. These AWS CLI steps start after the link exists, with the project's ID in `PROJECT_ID`.

**1. Attach the storage.** The S3 bucket and KMS key are recorded per project, not on your AWS account. Supply the key's ARN, the bucket's ARN and the ID of the account that owns the bucket:

```bash
aws bedrock put-project-data-retention-storage \
  --project-identifier "$PROJECT_ID" \
  --model-provider anthropic \
  --storage-destination customer_managed \
  --storage-configuration "kmsKeyArn=arn:aws:kms:us-east-1:111122223333:key/1234abcd-12ab-34cd-56ef-1234567890ab,s3BucketArn=arn:aws:s3:::amzn-s3-demo-bucket,s3BucketOwner=111122223333" \
  --region us-east-1
```

A `ConflictException` from this command means that AWS has not yet received Anthropic's approval. Wait a few minutes and run it again.

**2. Enroll the project.** This command switches EFS on for the one project:

```bash
aws bedrock put-trusted-access-program-project-enrollment \
  --program-identifier anthropic-efs \
  --project-identifier "$PROJECT_ID" \
  --opt-in enabled \
  --region us-east-1
```

**3. Route the traffic.** Each EFS request goes to the `bedrock-runtime` endpoint in the Region of the project and carries two identifiers: the project and the user profile linked to it. The two omissions behave differently. Leaving out the profile, or sending another one, produces a 400 error. Leaving out the project may produce no error at all, because the request can simply be served without EFS. A successful response therefore doesn't prove that EFS applied, so confirm that your code always sends the project ID.